**Questions and Answers on Anthropic's Retail AI Readiness Matrix**

The matrix appears in Anthropic's Enterprise AI Transformation Guide for Retail and rates each dimension at 1-2, 3-4 or 5-6.

*What separates weak customer data infrastructure from strong?*
At 1-2, data is split among point-of-sale (POS), e-commerce and loyalty systems and nobody has a unified view. A customer data platform (CDP) with basic segmentation marks 3-4. Real-time unified profiles and automated privacy controls mark 5-6.

*How is omnichannel integration judged?*
Independently operating channels sit at the bottom. Shared inventory visibility and some data flows define the middle. A seamless customer experience across all touchpoints earns the highest range.

*Do brand guidelines alone earn a top governance score?*
No. Guidelines paired with manual review processes rate 3-4 on brand and content governance. Reaching 5-6 takes automated brand compliance and AI trained on the brand's voice, while lacking style guides and a consistent voice rates 1-2.

*What does the matrix look for in supplier connections?*
The vendor and partner ecosystem row rises from limited integrations and manual data exchange, to connected key partners with some API access, to an open ecosystem with real-time supplier coordination.

*And in physical stores?*
Store technology readiness begins with legacy POS and limited connectivity. Modern POS with basic store analytics is the middle level, and connected stores with real-time inventory and associate tools are the top.

*Which companies did the guide point to?*
It named Shopify, L'Oréal and Lotte Homeshopping as already moving from pilot to production with Claude.